**My admin key gets rejected when I create a service account**

*I thought an `sk-ant-admin` key could do everything in the Claude Admin API. It lists members fine from Python, but creating a service account fails.*

An Admin API key covers most endpoints, but not these. Service account calls and workload identity federation (WIF) calls, meaning federation issuers and federation rules, reject API keys and need an `org:admin` OAuth token. The SDK reads that token from `ANTHROPIC_AUTH_TOKEN`. If `ANTHROPIC_API_KEY` is set as well, the SDK uses the API key, so unset it for this script.

With the token in place, create the account like this:

```python
sa = client.beta.organization.service_accounts.create(name="inference-worker", organization_role="developer")
```

The role argument on this call is `organization_role`, and the returned `sa.id` identifies the account in later calls.